**Why a clinic memo arrives with blanks**

A student who generates a memo with the Claude for Law School Clinics plugin finds the application and the conclusion deliberately empty, because that reasoning is the student's to supply. Those gaps are labeled `[STUDENT ANALYSIS: ...]` and `[STUDENT CONCLUSION: ...]`. A third kind of gap appears when a rule statement still has to be researched and cannot be read as a conclusion. The student closes it by running the `/research-start` command and writing in the result, and the scaffold marks that spot `[RESEARCH NEEDED: ...]`.